**Pre-launch audit: four things that are on until you turn them off (Claude Managed Agents, beta)**

Claude Managed Agents, in beta under the header `managed-agents-2026-04-01`, grants broad access in several places when a setting is omitted. Run through these checks before an agent takes real traffic.

**1. Count the built-in tools.** Adding `agent_toolset_20260401` with no further settings gives the agent all eight:

| Group | Tools | Reach |
| --- | --- | --- |
| Commands | `bash` | Any command, requests to allowed hosts included |
| File changes | `write`, `edit` | Files in the sandbox |
| File reads | `read`, `glob`, `grep` | Files in the sandbox |
| Web | `web_fetch`, `web_search` | Pages and search results, returned through Anthropic's servers |

The audit passes when `default_config.enabled` is `false` and `configs` names only the tools the job requires. The field is spelled `defaultConfig.enabled` in Java and PHP, and `DefaultConfig.Enabled` in C# and Go.

**2. Count the MCP tools.** An MCP toolset starts with every tool its server exposes switched on. Apply the same pattern of disabling by default and enabling by name, which also keeps off any tool the server gains later. Remove any MCP server the agent never uses.

**3. Inspect the custom tools.** These execute in your application, so the controls live in your code. Confirm that each call's input is validated and that the tool's reach is limited.

**4. Check memory store access.** A memory store holds text that carries across sessions, and it attaches as `read_write` unless told otherwise. Later sessions treat what was saved as trusted memory. If the agent reads any text that people outside your team can write, such as tickets or webpages, attach the store as `read_only`. The exception is an agent that must write to it.